# Worked example: reviewing a single-page app that signs in with Zoom

Suppose a developer is building a single-page app (SPA) that users authorize through Zoom, and testing ends in error 4709. A review using the zoom-oauth skill from the partner-built Zoom plugin for Claude might go as follows.

**Reading the code.** In the skill's reference, 4709 means the redirect URI does not match. It is a different problem from 4711, a scope mismatch, and from 4735, an invalid refresh token. The developer can set scopes and refresh logic aside for now. The skill calls 4709, "Redirect URI mismatch", the number-one Zoom OAuth error.

**Finding the difference.** The redirect URI must match exactly, so the developer compares the two versions piece by piece. Both use `https://`, which rules out an `http://` versus `https://` conflict. Both use port `:3000`, so this is not a `:3000` versus `:3001` conflict. One path is `/callback` and the other is `/callback/`. The trailing slash makes them different addresses, and aligning them removes the mismatch.

**Checking PKCE.** An SPA is a public client, because like a mobile app it cannot keep secrets. The skill says public clients are required to use PKCE (Proof Key for Code Exchange), which prevents authorization code interception. The app has none, so the developer adds it.

**Checking state.** The skill relies on the state parameter to prevent CSRF (cross-site request forgery). This app generates a random state before the redirect and stores it in the session, but it never verifies the value on the callback. The developer adds that third step.